Upgrading a parcel-locker status bot from Claude Haiku 4.5 to Claude Haiku 5.5 looked like a one-line change. The bot writes the first words of the model's answer itself and caps its reasoning tokens, and during the upgrade the developer also added a list of backup models. Requests to the Claude API now return 400.

Claude Haiku 5.5 rejects each of the three:

- an assistant prefill, meaning the pre-written start of the reply
- `thinking: {type: "enabled", budget_tokens: N}`
- a `fallbacks` list, since Claude Haiku 5.5 has no server-side fallback

All three need to be removed from the request. The first two worked before because Claude Haiku 4.5 accepts prefill and `budget_tokens` on every API version. Claude Haiku 4.5 accepts the sampling parameters (`temperature`, `top_p`, `top_k`) only on API version `2023-06-01`.